**Does having tests in my repo actually matter when I hand work off to Claude Code in the cloud?**

Yes, and it's worth considering a test suite if your GitHub repository lacks one. A Claude Code cloud session runs on cloud infrastructure instead of your machine and works without your active supervision, so Claude benefits from a way to check its own results. A test suite makes it easier for Claude to verify that it has successfully completed the task. In a refactor, for example, the tests let Claude confirm that existing functionality didn't break. In a test-driven backend change, Claude can use test failures to find and fix problems before it creates the pull request for you to review.